**Visual hierarchy in the S&P Global tear sheet**

A tear sheet packs a company summary into very little space, and the S&P Global tear-sheet skill, part of a partner-built plugin in Anthropic's anthropics/financial-services repository, organizes that space with type size, thin rules and indentation. The page is US Letter portrait with 0.75-inch margins, or 1080 DXA per side, DXA being the length unit used in the skill's layout settings. Text defaults to Arial, stepping down from an 18pt bold company name to 11pt bold section headers, 9pt body text, 8.5pt table text and a 7pt italic footer. In the half-point units that docx-js uses, those sizes are 36, 22, 18, 17 and 14. Individual templates may override them in their reference files' Formatting Notes.

Sections are divided by a thin #CCCCCC line beneath each header. The line is a bottom border on the heading paragraph itself, not a separate paragraph or `thematicBreak`, because an extra paragraph would add spacing and leave excessive white space. The header has 12pt above and 0pt below, followed by 4pt before the content.

Bullets always use the • character; -, ▸ and numbered lists are not mixed in. Depth signals purpose. Synthesis or analysis bullets, found under Earnings Highlights, Strategic Fit, Integration Considerations and Conversation Starters, are interpretive, so they are indented 360 DXA (0.25") with a hanging indent to look distinct from tables and prose. Informational bullets in relationship sections take a 180 DXA indent without a hanging indent. No bullet section may carry a left-border accent, because docx-js renders such borders inconsistently and leaves artifacts, so indentation and text size do that work.